A school IT developer has Claude configure gradebook software on a 2560x1440 lab machine, returning 1280x720 screenshots, and needs the arithmetic to turn Claude's clicks into real positions. In the beta computer toolset of the Claude Python and TypeScript SDKs, this conversion belongs in the driver, the developer's subclass of `BetaAbstractComputerToolset20260801`. To reach the display, compute `x * display_width // screenshot_width`, and likewise for y with heights. The inverse ratio takes a display position back to screenshot pixels.

```python
SCREENSHOT_SIZE = (1280, 720)
DISPLAY_SIZE = (2560, 1440)

def to_display(coordinate: list[int]) -> tuple[int, int]:
    x, y = coordinate
    width, height = SCREENSHOT_SIZE
    return x * DISPLAY_SIZE[0] // width, y * DISPLAY_SIZE[1] // height

def to_screenshot(x: int, y: int) -> tuple[int, int]:
    width, height = DISPLAY_SIZE
    return x * SCREENSHOT_SIZE[0] // width, y * SCREENSHOT_SIZE[1] // height

to_display([640, 360])  # (1280, 720)
```

TypeScript uses `Math.floor` for the rounding. A full driver also refuses out-of-bounds points with `ToolError`.